A legal operations manager reads a case briefing that rates a dispute "risk: high" and wants to know where the information came from and what "high" is measured against.

The `matter-briefing` skill in the litigation-legal plugin of Anthropic's claude-for-legal repository loads four files, all under `~/.claude/plugins/config/claude-for-legal/litigation-legal/`:

- `matters/_log.yaml`, which holds the matter's structured row
- `matters/[slug]/matter.md`, the narrative intake
- `matters/[slug]/history.md`, the event log
- `CLAUDE.md`, which supplies the risk calibration and relevant stakeholders

Here `[slug]` stands for the matter's short name. The first three files describe the matter itself. The fourth answers the manager's second question: the skill loads the risk calibration so that "risk: high" means something specific rather than generic. To see what the rating is measured against, she opens that `CLAUDE.md`.